**I've got a Claude API key, so I assumed I could use the RBAC Groups API like any other endpoint. Is that right?**

Not necessarily. Access to the RBAC Groups API depends on what kind of organization you belong to: it is available to Claude Enterprise organizations only. That limit applies to the API as a whole, including the beta endpoint that creates groups, `POST /v1/organizations/rbac_groups`. The groups this endpoint makes are created in the Claude Enterprise tenant, so if your organization is not a Claude Enterprise organization, the RBAC Groups API is not available to you. Confirm your organization type before you build any automation around it.